A newsroom editor wants reporters to see and approve each page before Claude opens it, so they know where a summary's material came from. For now she tells them to start every chat with "check with me before you open any link".

Claude Desktop on third-party (3P) has a setting that replaces the reminder. The administrator sets `WebFetch` to `"ask"` in `builtinToolPolicy`, and Claude then asks before every fetch. Web Fetch is the built-in tool that retrieves the contents of a specific URL.

Without this setting, many pages open with no question. Under the `allowedEgressHosts` entry for public web pages, available in Claude Desktop 20.3155.0 or later, the Claude tab opens a page directly when the user gave its address, Web Search found it, or a page already read on the same site links to it.